# Trace: one turn, three requests, one fetch budget

This hypothetical log follows an agent on the Claude Messages API that uses `claude-opus-5-6`, a client-side `lookup_order` tool and this web fetch definition:

```json
{"type": "web_fetch_20250910", "name": "web_fetch", "max_uses": 3}
```

`max_uses` limits fetches per turn, and a turn may cover several API requests.

| Request | How it starts | Direct fetches | Running count |
|---|---|---|---|
| 1 | User message with four URLs | One succeeds, one fails | 2 |
| 2 | Resumes after `pause_turn` | One succeeds | 3 |
| 3 | Last message holds only `tool_result` blocks | One attempted | Over the limit |

**Request 1.** The failed fetch uses up a slot exactly as the successful one does.

**Request 2.** Resuming after `pause_turn` continues the existing turn, so counting picks up at 2. Claude fetches once more and then calls `lookup_order`.

**Request 3.** A final message made up solely of `tool_result` blocks is the other way to continue a turn. The fourth direct call comes back as a `web_fetch_tool_result` error with the code `max_uses_exceeded`.

Two variations change the outcome. The first is dynamic filtering (`web_fetch_20260209` or later, with Claude 4.6 and later models or Claude Mythos Preview), where Claude can fetch from code running on the code execution tool. Fetches made that way in requests 1 and 2 would not be carried into the count for request 3. Going over the limit from inside code also looks different: the code execution run ends with an error.

The second variation is Resumable Messages, in beta. Resuming with a resumption token applies `max_uses` to each request separately, so the turn could exceed three fetches.